The Claude Models API's beta endpoint `GET /v1/models/{model_id}` has two uses. First, its response gives information about a specific model. Second, it can resolve a model alias to a model ID. An alias is an alternative name accepted in place of the model identifier, so a developer who holds only an alias can place it in the path and use the response to learn which model ID the alias corresponds to.